**An error after adding a second document collection**

Hana's app for a language school answered from course articles, sent to the Claude API as `search_result` blocks (one block per retrieved document). She added a second function that builds blocks for timetable articles, and requests mixing both kinds began returning an error. The new function had left out one line that the old one included.

Claude cites a search result only if citations are enabled on it, so every block needs the setting. If some search results have citations enabled and others don't, the API returns an error. Hana's fix in Python is to add the last field to the timetable blocks too:

```python
{
    "type": "search_result",
    "source": "help.example.com/timetable",
    "title": "Evening class times",
    "content": [{"type": "text", "text": "Evening classes start at 6 pm."}],
    "citations": {"enabled": True},
}
```